Astronomer Data Agents, the Claude plugin for Apache Airflow and Astronomer, counts two capabilities for building and repairing pipelines among its key features. The first is a structured workflow for authoring DAGs, Airflow's pipeline definitions, which has validation checkpoints. The second is what the marketplace listing calls deep failure diagnosis, which comes with root cause analysis.